`extract_variables(prompt_template)` is a Python helper defined in the Claude Cookbook recipe "Generate synthetic test data for your prompt template". It takes your prompt template as a string and returns the set of variable names in it. A variable is a placeholder to be filled in later, written inside double curly brackets. For a template containing `{{DOCUMENTS}}` and `{{QUESTION}}`, the identified names are `DOCUMENTS` and `QUESTION`.

```python
import re

def extract_variables(prompt_template):
    """Extract variables from a prompt template."""
    pattern = r"{{([^}]+)}}"
    variables = re.findall(pattern, prompt_template)
    return set(variables)
```